**Four of our five Claude models on Amazon Bedrock list `none` under `allowed_modes`. The fifth doesn't. Flip the account anyway?**

Hold off. During zero data retention (ZDR) setup, a model whose `allowed_modes` doesn't include `none` means that you leave the retention mode unchanged and contact your Anthropic account team. The value comes from the `bedrock-mantle` request "Check a model's effective mode and allowed modes" in AWS's data retention guide, and `none` in it shows that your account can use the model with ZDR. The reason for caution is what the mode does: with `none` set, Amazon Bedrock blocks any model that would store requests or responses. This case differs from a model that the request can't find at all, which you test after setting the mode.